**Our backend always calls Claude from the same few data center addresses. Can Anthropic refuse traffic for our organization that comes from anywhere else?**

Yes, through IP allowlisting. You give Anthropic the IP ranges that you trust, and requests covered by the feature are accepted only from those ranges. The benefit shows when an API key leaks: an attacker holding the key has a much harder time using it, which can prevent data leaks and lowers the odds that you pay for abusive use.

Plan around its status, though. IP allowlisting is a beta feature, offered under your agreement with Anthropic (for example, the Commercial Terms of Service and the Service Specific Terms), and both its settings and its behavior can change while the beta lasts.